**Q: Staring at an empty `SKILL.md` for my first Agent Skill. Are there established building blocks I can start from?**

Three common authoring patterns give you a starting point, and each answers a different need.

- **Template pattern:** provide a template for the output format, with strictness matched to your needs. It can be an exact structure or a flexible default.
- **Examples pattern:** provide input/output pairs, as in regular prompting, when output quality depends on seeing examples.
- **Conditional workflow pattern:** guide Claude through decision points, such as whether a request creates new content or edits existing content.

A report-writing Skill would reach for a template, a commit-message Skill for examples, and a document Skill that both creates and edits files for a conditional workflow.